Paralegals at a law office are asking when Claude will be able to search the firm's document index again. The breached connection has been shut down and its keys erased, and the IT lead needs the order of work for getting back online.

Restoring service after an MCP tunnel compromise in Claude Enterprise means setting up a new tunnel, since archiving the old one is permanent. The Owner and the engineer work together:

1. Rebuild or replace any cluster or host that could be compromised.
2. Choose the files: new ones if the old tunnel's banner said "This is a beta tunnel," otherwise the Helm values or `.env` may be kept and updated.
3. Follow the Helm setup or the Docker Compose setup with new tokens and a new certificate authority (CA).
4. Add the connectors again, with their new URLs.